`ensure_project_skills` in `merchant_agent_sdk` (anthropics/commerce-agents) makes the merchant agent's skills visible to the Claude Agent SDK by linking `../skills/*` into `.claude/skills/`, a gitignored folder inside `merchant-agent/runtime-agent-sdk`. The options then allow the `Skill` tool for those skill names. The static prompt from `merchant_agent.prompt` includes the same skill index, plus `SKILL_TOOL_ADAPTER`, defined in `commerce_common/agent_sdk.py`, which directs the model to `Skill` in place of `load_skill`.